**"unreadable reply" in place of a status in Claude Code's proxy error**

*Question:* Odd one. When Claude reads an artifact, Claude Code tells me the proxy refused the connection, but there's no HTTP number, only `unreadable reply`. What is it telling me?

*Answer:* The server at your proxy address didn't answer with an HTTP status line, so Claude Code had no status to report. That is the meaning of `unreadable reply`, and of any other text ending in `readable reply` that appears where the status normally goes. Check two things about the address in `HTTPS_PROXY` or whichever related proxy variable you set: that it really points at an HTTP proxy, and that the proxy is running.